The CLAUDE.md file of the assistant-ui × Claude Managed Agents quickstart (anthropics/claude-quickstarts) gives Claude an order of steps for when a user asks to set the app up, get it working or debug it. First Claude invokes the `/claude-api` skill, which the file calls the source of truth for every SDK call in `app/api/` and every field in `agents/` and `environments/`. Its warning reads: "Don't guess field names; the beta surface moves." Next Claude reads `./skill.md`, walks the user through its Setup checklist step by step, and turns to its Gotchas and debugging table when something is off.